**`rbacGroups.list` for Claude Code managed settings (Anthropic TypeScript SDK, beta)**

`client.beta.organization.claudeCode.managedSettings.rbacGroups.list` lists an organization's Claude Code managed settings by RBAC (role-based access control) group. This beta method of the Anthropic TypeScript SDK takes only a params object, with no group ID, and sends GET /v1/organizations/claude_code/managed_settings/rbac_groups. Its return type, `BetaClaudeCodeRBACGroupManagedSettingsSummariesPageCursor`, is a cursor-paginated page whose entries are summaries.

```typescript
const page = await client.beta.organization.claudeCode.managedSettings.rbacGroups.list({ ...params });
```